To call Claude from C# with AWS IAM access control and AWS Marketplace billing on Claude Platform on AWS, a .NET project first adds one package:

```
dotnet add package Anthropic.Aws
```

It then needs a region and a workspace ID, which can be supplied in the `AWS_REGION` and `ANTHROPIC_AWS_WORKSPACE_ID` environment variables. The expression that yields the client is `new AnthropicAwsClient()`.